**I assume the competitor watchlist tool in Claude's vidIQ plugin follows and unfollows channels on its own as it finds better ones. Is that how it works?**

No. The vidiq-competitor-watchlist component of the vidIQ plugin can propose follow/unfollow changes, but the ones it executes are those that have been explicitly approved. The rest of its work is research on an authorized YouTube channel. It audits the channel's competitor watchlist, identifies direct competitors and format references, and discovers emerging channels. So it may suggest following an emerging channel it has discovered, and carrying out that follow depends on your explicit approval.